The Nutrient PDF Editor plugin, listed in the Claude marketplace for working with PDFs directly from Claude, has five annotation tools:

- `create_annotation`
- `read_annotations`
- `update_annotation`
- `delete_annotation`
- `apply_annotations`

The read and apply tools use the plural `annotations` in their names, whereas the create, update and delete tools use the singular `annotation`.